Hook options in the Claude Agent SDK for TypeScript have required arrays in two places since version 0.3.327. The first is the value given for a hook event, such as `PreToolUse`. The second is the `hooks` field of a matcher, the entry that holds the hooks themselves. The release listed this as a breaking change and named the values that it began to refuse in those positions: a Set, a generator, a plain object, `true` or a number.